Over months of messaging Claude from his phone about a house renovation, Luis built up many saved notes. After moving them into a project, he found one huge note about materials missing from the project's memory, although the shorter ones were there.

Luis had used "Copy to project" (Pro, Max, and Ultra plans), which copies data from Dispatch, the retired limited beta feature in Claude Cowork, into a private project called "Claude Dispatch." His preferences, his ongoing work, and the notes Claude kept are copied into two places: the project's memory and the project's Library. Size creates one exception, because a note over 100 KB goes to the Library only.

If the materials note is larger than 100 KB, the Library is where Luis should look for it. The original data in Dispatch isn't changed or deleted by copying.